A machine learning engineer at a small company has just moved her team's models onto AMD hardware. She would like to avoid hunting down separate skills for each job, and she wonders whether AMD has gathered its own in one place.

AMD Skills answers that question. It is a plugin listed in the Claude marketplace at claude.com/marketplace/plugins/amd-skills, and it bundles AMD's verified Agent Skills into a single plugin. Because the skills arrive together, one plugin covers work that ranges from local AI on Ryzen AI to serving large language models on AMD Instinct GPUs, tuning inference throughput, and studying GPU kernel and PyTorch trace performance. To get it, she opens the marketplace listing, which offers an install option and a "View source" link to the plugin's source.